# Decision guide: callback or hook for user involvement in the Claude Agent SDK

The Claude Agent SDK offers a callback and two hooks for bringing a person or a check into a tool call. The right choice depends on which calls must be seen and how long the answer may take.

**A user is present and can answer while the process runs.** Pass a `canUseTool` callback in the query options (`can_use_tool` on `ClaudeAgentOptions` in Python). It receives Claude's approval requests, such as permission to delete files, and its clarifying questions, such as which database to choose. The application shows the request and returns the decision. The tool call waits until the callback returns.

**The application must check calls that never reach the callback.** Use a `PreToolUse` hook. Deny rules, the permission mode and allow rules are evaluated ahead of `canUseTool`, so a call can be settled without it. Reads of files inside the working directories are an example. The hook is able to allow, deny or modify these calls.

**The answer may take longer than the process can reasonably stay alive.** Register a `PreToolUse` hook that returns the `defer` decision instead of waiting in the callback. After the turn ends with the `tool_deferred` stop reason, the process can exit and later resume from the persisted session.

**Someone needs to be told that a call is pending.** Use the `PermissionRequest` hook, which sends external notifications while a tool call waits for approval.

| Need | Mechanism |
| - | - |
| Collect an approval or answer now | `canUseTool` |
| Check calls that skip the callback | `PreToolUse` hook |
| Exit and resume after a slow decision | `PreToolUse` hook returning `defer` |
| Notify externally about a waiting call | `PermissionRequest` hook |